A small agency runs nightly copywriting jobs with Claude for several client businesses. The developer wants each night's bulk job to be attributed to the client it was done for, and she has been tracking that in a spreadsheet.

The Message Batches API has a header for this. On `POST /v1/messages/batches`, the optional `anthropic-user-profile-id` header carries the user profile ID to which the batch's requests are attributed. It is intended for acting on behalf of a party other than your own organization, which is the agency's position.

The header applies to every request in the batch, so a batch sent with it is attributed to that one profile throughout. She also needs to check the individual requests: any request whose `user_profile_id` body field conflicts with the header is errored.